A product counsel filled in her settings for the `product-legal` plugin of anthropics/claude-for-legal when they were kept in a cache folder, and she worries that the work is stranded there. The `cold-start-interview` skill has a migration step for this. It applies when a populated CLAUDE.md, meaning one with no `[PLACEHOLDER]` markers, exists at the old cache path but not at the config path:

```
old:    ~/.claude/plugins/cache/claude-for-legal/product-legal/*/CLAUDE.md
config: ~/.claude/plugins/config/claude-for-legal/product-legal/CLAUDE.md
```

In that case the skill tells Claude to copy the file to the config path and show her what was migrated. She sees exactly which settings were carried forward, and she does not have to move the file by hand.